**Q: Could you give me real numbers? We have three Standard seats and two Premium seats on our Claude Team plan, and we're thinking of adding one more Premium. What happens to our API credits?**

With three Standard seats and two Premium seats, your team receives $260 a month in Claude API credits. On the Claude Team plan, those credits are pooled into one shared monthly balance for all seats. Adding a third Premium seat brings the total to $360, starting with the next cycle's credits, because the pool is calculated from the seats on the plan each time credits are deposited. Both amounts are under the $500 monthly cap that applies to the Team pool.